Switching an application from one Claude model to another does not take away access to stored uploads. What varies is the platform and the API: the Claude API, Claude Platform on AWS, and Claude Models on Google Cloud (Anthropic managed) list both the Messages API and Managed Agents, while Microsoft Foundry (hosted on Anthropic) lists just the Messages API. Wherever one of these appears, its support for the Files API extends to all models, provided that a model given a `file_id` in a Messages request supports the file's type.